An IT administrator at a literacy charity, Priyanka, is about to roll out a new AI writing tool. The charity's rules on AI were drafted with Claude and come up for review once a year, eight months from now. She cannot tell whether the rollout should reopen them or wait.

An AI usage policy drafted with Claude should name the events that call for an interim update, which is a revision made between annual reviews. Claude Academy recommends four such triggers:

- when adopting new AI tools
- after policy violations
- when regulations change
- based on sector guidance

Priyanka's rollout matches the first, so the policy gets updated now. She can ask Claude: "Add these four triggers for interim updates alongside the annual review." To make the procedure formal, she can also request a "Policy Amendment Process" section.